**Q: I inherited a self-hosted Claude Managed Agents server, and its inference provider isn't `gateway`. Do I need to dig around to learn whether model replies arrive streamed?**

You already have the answer: they stream. A server on any provider other than `gateway` streams its replies. Non-streamed replies need two things together, the `gateway` provider and its `streaming` setting turned off.

This matters when long replies fail through a model gateway, because the fix depends on the mode. On your server the streaming fix applies, which is to turn off the gateway's buffering. Getting non-streamed replies would mean switching to the `gateway` provider first, after removing settings that it doesn't accept, such as `inference.model_fallback`.